**Reading a request message in Java after upgrading to SDK v3**

A beta system message may lack content in v3 of Anthropic's Java SDK for the Claude API (API version `2026-10-21`), so beta code receives an `Optional<BetaMessageContentParam>` from `content()`. Non-beta code receives a `MessageContentParam`, and calls to `role()` need no edit. Calls to the underscore methods `_role()`, `_content()`, and `_additionalProperties()` do need one, as those methods moved from the message union to the role classes. Reach the right class first with `asUser()`, `asAssistant()`, or `asSystem()`.